Players at a pub quiz tap "hint" on their phones and then wait for Claude's reply while the round's timer runs down. The hints are good, and the developer does not want to lose that by making them arrive sooner.

`/claude-api latency-optimize`, a command in the claude-api skill, addresses this case: reducing a Claude app's response time while quality holds. It pairs with `/claude-api build-eval`, which produces an eval made of sample inputs, a runner that calls the app's real entry point, a grader and a baseline score. That baseline records how good the hints are before any speed work begins.

If faster responses were why the developer built the eval, he runs `/claude-api latency-optimize` next. Its sibling, `/claude-api cost-optimize`, covers the other target, lower spend at held quality. He should also commit the eval, as recommended, so that it can be rerun.